**Q: I want July's cloud sessions from just two of our claude.ai organizations. How would I phrase that to the Claude Compliance API?**

Send one `organization_ids[]` value for each organization and add a creation-time window to `GET /v1/compliance/apps/sessions/remote`. The parameter accepts up to 500 values. If you leave it off, the list covers every claude.ai organization that your Compliance Access Key can read.

The time bounds are `created_at.gte`, `created_at.gt`, `created_at.lt`, and `created_at.lte`, each an RFC 3339 timestamp. For July 2026:

```
created_at.gte=2026-07-01T00:00:00Z
created_at.lt=2026-08-01T00:00:00Z
```

These bounds apply to when a session was created, not to its latest activity. The endpoint is available only to Claude Enterprise organizations and requires the `read:compliance_user_data` scope.